The same `tools/call` request sent 3 times, with no information coming back about the reason for failure, was the retry pattern reported in the Model Context Protocol (MCP) proposal SEP-1303 on 2025-08-05. It typically arose when a user supplied just a day and month or a relative date and the request carried a date in 2024, which a tool requiring future dates rejected with a Protocol Error. The application that the proposal named in this example was Cursor.